A farm-irrigation planner receives Claude's requests to look up weather, and its developer has been picking values out of the JSON arguments one key at a time. The Anthropic Java SDK's beta Messages types do that parsing. A `BetaToolUseBlock` represents one tool call from Claude, and `BetaToolUseBlock.input(Class<T>)` turns its JSON parameters into an instance of the class that defines the tool. Check `name()` first so that the right class is used.

```java
private static Object callTool(BetaToolUseBlock toolUseBlock) {
    if (!"get_weather".equals(toolUseBlock.name())) {
        throw new IllegalArgumentException("Unknown tool: " + toolUseBlock.name());
    }

    GetWeather tool = toolUseBlock.input(GetWeather.class);
    return tool != null ? tool.execute() : new Weather("unknown");
}
```

`GetWeather` is the developer's tool class, `execute()` is its own method, and `Weather` is its result type. The helper throws for names it doesn't recognize, and it tests the parsed instance for null before running it, falling back to `new Weather("unknown")`.